A museum curator is preparing an exhibition on regional ceramics and has gathered catalog entries, loan letters, essays and photographs. He wants to put all of it in one Claude project and wonders how much more the project can take once it nears the limit of what Claude can hold in its context window.

Retrieval augmented generation, shortened to RAG, answers that. RAG for Claude projects is a technology that lets a project store and access significantly more knowledge than before. When the curator's project knowledge approaches the context window limit, Claude enables RAG mode, which expands the project's capacity by up to 10x while keeping the quality of responses. The figure is an upper bound of ten times the content. The curator needs a paid plan (Pro, Max, Ultra, Team, or Enterprise), and he simply keeps uploading his files to the project.